The JSON given to Claude Code's `--agents` flag maps names to definitions. Each top-level key is an agent's name, which shouldn't start with `-`, and the value is that agent's definition. Inside it, `prompt` is the system prompt, equivalent to the markdown body of a file-based subagent.

```bash
claude --agents '{
  "debugger": {
    "description": "Debugging specialist for errors and test failures.",
    "prompt": "You are an expert debugger. Analyze errors, identify root causes, and provide fixes."
  }
}'
```

In this call, `debugger` is the name.